An operations manager looks after his firm's deal data. Before the team connects an AI assistant to it, he wants to see how many actions the connection offers and how they split between fetching things and adding things.

For the Affinity plugin for Claude, the marketplace listing gives him a list he can count. It shows 24 tools. Three of them are create tools:

- `create_list_entry`
- `create_note`
- `create_reminder`

The remaining 21 all have names that begin with the prefix `get_`, for example `get_company_info`, `get_lists` and `get_transcript_fragments`. By name, then, the tool set divides into 21 get tools and three create tools, and the three create tools are named for list entries, notes and reminders.